**`model` and `context_window.context_window_size` in Claude Code hook input**

`model` and `context_window.context_window_size` are two fields that Claude Code 2.1.345 (December 10, 2026) added to what certain hooks receive. Three kinds of hooks get them: tool hooks, permission hooks and Stop hooks. A hook of one of these kinds can read either field from its input.